**Sending the audit trail to a collector the team already runs**

Devraj, a platform engineer at an online retailer, operates an OpenTelemetry collector that receives data from the company's internal tools. The business has started using Claude in Excel and Outlook, and he wants the record of that activity to land in the same place. He has been wondering whether he needs to write an export script.

Claude for M365, the set of Claude-powered add-ins for Excel, PowerPoint, Word, and Outlook, has an admin option that covers this. It offers OpenTelemetry audit for enterprise admins, and admins can configure a custom OpenTelemetry collector, which routes the audit trail to a collector that they operate themselves. The setup uses configuration keys, and a span reference accompanies them. Devraj works with the Claude for M365 admin to point the audit trail at his existing collector.